A mobile video engagement that drops calls for a rejoin flow, and that is one of the Zoom Contact Center scenarios covered in anthropics/knowledge-work-plugins. Two others are letting a campaign drive the choice of channel (chat, ZVA, video or scheduled callback) and building a Smart Embed CRM softphone that uses postMessage event contracts. They are listed in the Zoom plugin's skill called `build-zoom-contact-center-app`.